**Q: `eventsListChanged` and `io.modelcontextprotocol/events`: who owns these names in MCP?**

Both belong to the Events extension. SEP-3415, the Model Context Protocol (MCP) proposal for that extension (created 2026-10-05, status Final), reserves the label `io.modelcontextprotocol/events`. It also reserves the `eventsListChanged` field of the notification filter used with `subscriptions/listen`, the MCP request on which a server delivers notifications over an open connection. The Events extension is the mechanism through which a client subscribes to upstream happenings, such as a Slack message or a PagerDuty incident. If you are designing another extension or a custom filter, choose a different label and a different field name, because these two are taken.